**Email campaigns, SMS campaigns and templates compared in the Brevo plugin for Claude**

The Brevo plugin, which links a Brevo account to Claude, can produce three kinds of content: HTML email templates, draft email campaigns and draft SMS campaigns. Its Claude marketplace listing treats all three alike in one respect. Each is saved directly to the user's Brevo account so that the user can review it before sending.

The tools for the three content types share a naming pattern, with a plural "get" tool, a singular "get" tool and a "create" tool.

| Content type | Plural "get" | Singular "get" | "Create" |
|---|---|---|---|
| Email campaigns | `email_campaign_management_get_email_campaigns` | `email_campaign_management_get_email_campaign` | `email_campaign_management_create_email_campaign` |
| SMS campaigns | `sms_campaigns_get_sms_campaigns` | `sms_campaigns_get_sms_campaign` | `sms_campaigns_create_sms_campaign` |
| Templates | `templates_get_smtp_templates` | `templates_get_smtp_template` | `templates_create_smtp_template` |

Beyond this shared pattern, the groups differ. Email campaigns are accompanied by an analytics tool for A/B test results, `campaign_analytics_get_ab_test_campaign_result`. Templates have a fourth tool of their own, `templates_send_test_template`. SMS campaigns have only the three tools shown in the table.

The prefixes differ as well. Email campaign tools begin with `email_campaign_management_`, while the A/B test tool begins with `campaign_analytics_`. SMS tools start with `sms_campaigns_`. Template tools start with `templates_`, and three of the four have `smtp` in their names, the exception being `templates_send_test_template`.